Dev, a data analyst at an insurance broker, tried to merge two search result lists by adding their scores: the embedding search score plus the keyword search score for each passage. The combined ranking did not make sense to him.

In a hybrid RAG pipeline, such as the multi-index design in the Claude Academy course on Claude with Google Cloud's Vertex AI, raw scores from vector search and BM25 cannot simply be combined. The two methods use different scoring systems. Vector search, which compares embeddings, returns cosine similarity scores. BM25, the lexical keyword method, returns relevance scores.

Dev should stop summing the raw numbers and merge the lists with Reciprocal Rank Fusion (RRF). RRF looks at the rank position of each passage in each result list instead of its raw score, so the difference between scoring systems does not affect the merge.